Within Anthropic's claude-for-legal repository, the vendor-agreement-review skill addresses liability exclusions in its jurisdiction delta check, a comparison of the contract's governing law with places where enforceability diverges. It states that EU and UK unfair contract terms rules constrain consumer exclusions, citing UCTA 1977 and the Consumer Rights Act 2015. It also says some US states limit exclusion of gross negligence or willful misconduct. The skill marks the item `[jurisdiction — verify]`.